An agency developer delivers a webinar page to a new customer. The record button worked on his own test account, but he is unsure that it will work on theirs, and he wants the page to find out before anyone clicks.

The Zoom plugin's recording guide for the Zoom Video SDK for Web, kept in the anthropics/knowledge-work-plugins repository, advises checking `canStartRecording()` first. The reason is that cloud recording must be enabled on the Zoom account. The method belongs to the recording client, which the app gets after joining the session:

```javascript
const recordingClient = client.getRecordingClient();
const canRecord = recordingClient.canStartRecording();

if (!canRecord) {
  console.log('Cloud recording not enabled for this session');
}
```

He calls `recordingClient.startCloudRecording()` only after this check passes. The guide's React example uses the same check: it stores the result as `canRecord` and shows recording buttons only when that value is true and the user is host.